**Q: Python SDK, got a connector ID. How do I get the roles tied to it?**

Call `client.beta.organization.connectors.rbac_roles.list(connector_id, **params)`. In the Anthropic Python SDK, `rbac_roles` is a sub-resource nested under the beta organization `connectors` resource, and it lists the RBAC (role-based access control) roles for one connector. The connector's ID is the first argument.

```python
roles = client.beta.organization.connectors.rbac_roles.list(connector_id)
```

Here `client` is your Anthropic Python SDK client. The call goes to GET /v1/organizations/connectors/{connector_id}/rbac_roles, and the result is a `SyncPageCursor[BetaConnectorRBACRole]`, so each item has the type `BetaConnectorRBACRole`. `list` is the only method on this sub-resource, and the path includes `beta` because it lives in the SDK's beta namespace.